Validating a market figure before putting it to use is the purpose of the citations that accompany answers from Euromonitor International's Passport data in Claude. Each citation can be followed back to the Passport material behind the number. The Claude marketplace listing for the Euromonitor Passport connector states that "every response includes traceable citations to Passport sources."